An agronomy startup's crop-advice agent calls Claude through Claude Models on Google Cloud (Anthropic managed). Long chats about soil and irrigation are slow to start replying, and the team wonders whether sending only new messages would require changing platforms.

It wouldn't. Message threads are in beta on four platforms: the Claude API, Claude Platform on AWS, Claude Models on Google Cloud (Anthropic managed) and Microsoft Foundry. The feature belongs to the Messages API. The agent adds a `thread` parameter and the `message-threads-2026-08-12` beta header, sends the full conversation once, and then sends only new messages with the previous response's `id`.

One naming trap is worth knowing before the team starts. Claude Managed Agents has something called session threads, which is a different thing from message threads.